# Reply to a teammate: "Can we switch thinking off, and where does fast mode run?"

You asked two things about our Claude Fable 5.2 (`claude-fable-5-2`) deployment, so here are both answers.

On thinking: there is no off switch. Adaptive thinking is always on for Claude Fable 5.2, so our requests should either leave the `thinking` parameter out or send `{"type": "adaptive"}`. What we can adjust is effort, the parameter that controls thinking depth. It has five levels: `low`, `medium`, `high`, `xhigh`, and `max`.

I noticed the nightly refactoring job is pinned to `max`. Please bring it back to `high`, which is the API default and the recommended starting point, since most of the model's gain in capability is already present at that level. If we measure an improvement at `xhigh` on our hardest long-running coding and agentic runs, those runs can move up. `max` has two uses: measuring the model's ceiling, and the rare task where time and tokens don't matter. A job that has to finish by morning is neither.

On fast mode: Claude Fable 5.2 offers it in Messages API requests on four platforms.

1. The Claude API
2. Claude Models on Google Cloud (Anthropic managed)
3. Claude Models on Google Cloud (Google managed)
4. Claude in Microsoft Foundry

Foundry needs extra care. Fast mode there covers deployments hosted on Anthropic, and it goes by a separate model ID, `claude-fable-5-2-fast`.

You also mentioned the group that runs Claude Mythos 5.2. That model has fast mode in Messages API requests as well. The four platforms above are the list for Claude Fable 5.2, so that group should look up where Claude Mythos 5.2 has it.